A participant in a drug trial tells the study nurse about a rash, and adds that it probably came from a new laundry soap. The nurse wonders whether it counts when the medicine may have nothing to do with it.

His protocol adopted the example wording from Section 8.3.1 of the NIH/FDA protocol template in the clinical-trial-protocol skill, part of Anthropic's anthropics/healthcare GitHub repository. That text, citing 21 CFR 312.32(a), defines an adverse event as "any untoward medical occurrence associated with the use of an intervention in humans, whether or not considered intervention-related." The last clause settles his question: doubt about whether the intervention caused the rash does not take it outside the definition. The template offers this sentence as example text, provided as a guide and customizable as needed.